**Targeting elements and adding waits in Playwright tests**

When a Playwright script has to target an element, four descriptive forms are recommended: `text=`, `role=`, a CSS selector or an ID. When it has to wait at an appropriate point, the suggested calls are `page.wait_for_selector()` or `page.wait_for_timeout()`. Both pieces of advice are among the best practices of the webapp-testing skill, Anthropic's skill for testing local web applications, found in the anthropics/skills GitHub repository.